**Q: We're prototyping Claude Managed Agents memory on the Claude API and may deploy on Amazon Bedrock later. Does the agent get at its memory the same way on both?**

No, the mechanism differs, and memory stores are in beta on both platforms.

On the Claude API, an attached store appears as a directory in the session's sandbox, and the agent reads and writes it using the standard agent toolset, which must be enabled when you create the agent. Each read or write shows up in the event stream as ordinary `agent.tool_use` and `agent.tool_result` events for whichever tool touched the directory.

On Amazon Bedrock, no directory is mounted. The agent reaches a store through memory tools that the service runs, and you set this up by following AWS's documentation.